Deposition prep has stalled for Owen Castellano, an attorney representing a dental group against its billing software vendor. He remembers that the vendor offered a different excuse for each late delivery, but finding the exact sentences means scrolling through long email chains again.

Since Claude has already analyzed his discovery documents, a follow-up prompt in the same conversation can ask it to extract direct quotes, which spares him from sifting through large documents manually. He can write:

"Show me the specific emails where the vendor blamed us for each missed milestone. I want their exact words about why they were late, organized by milestone."

The result lets Owen compare what the vendor said at the time with what it claims now. He checks every quote for accuracy against the original email before it appears in a brief or a message to his client.